**Per-user daily metrics in the Claude API's beta organization analytics: which types cover Claude.ai, Claude Code and Claude Tag?**

Each of those three products has its own object in the beta organization Analytics API:

- `BetaAnalyticsChatMetrics` holds Claude.ai activity metrics for a single user on a given day.
- `BetaAnalyticsClaudeCodeMetrics` holds Claude Code activity metrics for a single user on a given day.
- `BetaAnalyticsClaudeTagMetrics` holds Claude Tag activity metrics for a single linked user on a given day.

Two details are easy to miss. The Claude.ai type is named "Chat" rather than after the site, and the Claude Tag type is defined for a *linked* user.